**Detecting a cut-off response in a scripted Claude Code run**

A script that runs Claude Code with `-p` and either `--output-format json` or `stream-json` can look in the `result` field for the sign of an interrupted stream. A script that uses the default text output sees the most recent text block that Claude Code retained from the turn, followed by the notice. Sometimes nothing was retained, as when compaction during the turn cleared it, and then only the notice prints. The wording to look for is "The response above may be incomplete." Releases before v2.1.219 discarded the produced response in text output and printed just that message.